**Q: I'm about to try /roadmap-update from Anthropic's product-management plugin to add a new feature. I assume it just slots the item in and leaves everything else alone?**

It doesn't work that way. The roadmap-update skill behind that command treats a roadmap as "zero-sum against capacity," meaning that the team's available time is fixed and new work has to displace existing work. Its instructions tell Claude that whenever a user asks to add something, it should always ask what comes off or what moves. The skill states the question plainly as "What comes off?" Expect to name an item that will be dropped or shifted to make room for your new feature.